**Q: I always add a marketplace first and then install the plugin as a second step. Is that still the only way in Claude Code?**

Not from Claude Code v2.1.292 onward. That version and later ones support `--marketplace <source>` on `claude plugin install`, which handles both steps in one command:

```bash
claude plugin install formatter --marketplace <source>
```

Claude Code installs the plugin from the marketplace at `<source>`, and if you haven't added that marketplace yet, it adds it first. Give the plugin by its bare name, such as `formatter`, instead of the qualified `name@marketplace` form. To confirm that your version has the flag, run `claude plugin install --help` in your shell.